**Q: How is the dedicated sprint planning screen laid out in Canopy, and what happens if my display is small?**

According to the Canopy build plan, `prompts/canopy/BUILD_PLAN.md` in Anthropic's archived GitHub repository anthropics/riv2025-long-horizon-coding-agent-demo, the sprint planning view is a split view. The backlog is on the left, the sprint is on the right, and a resizable divider separates them. On smaller screens, a tabbed view is the alternative. A dropdown selects which sprint to plan, and a "Create Sprint" button sits with it. The sprint's details are its name, dates and goal, and the sprint can be edited inline.